**Reading a child organization's Connector Request**

A key created for all of a parent organization's linked organizations can read member connector requests in one of the parent's child organizations, provided its scope is `read:org_audit` or `read:compliance_org_data`. The caller identifies the child by UUID or by its ID with the `org_` prefix, and the read then targets that child in place of the organization where the key was created. On Get Connector Request, an endpoint of the Claude API's Connectors API (beta, Claude Enterprise only), this value goes in the optional `organization_id` query parameter.